**The latest `session.status_idle` as a to-do list after reconnecting**

`session.status_idle` is the event to look up when a client reconnects to a paused Claude Managed Agents session. On the most recent one, `stop_reason.event_ids` lists the custom tool calls to answer. Filter that list before acting: leave out a call whose thread has terminated, and leave out one that already shows a result you didn't send. With async tools the list can be incomplete, since the latest idle event might not include a call that is waiting.